A hospitality group has Macs in its marketing office, managed with Jamf, and Windows PCs at its front desks, managed with Intune. Fatima, the endpoint administrator, has a working Claude Desktop setup for third-party inference on her own machine and needs files that each management tool accepts.

The **Export** menu of Claude Desktop's in-app configuration window has an option for each platform. For the Macs, she exports the `.mobileconfig` profile, which is for Jamf or any macOS MDM (mobile device management) tool. For the PCs, she exports the `.reg` policy file, which is for Intune, Group Policy, or any Windows MDM. If the group later moved its PCs from Intune to Group Policy, the `.reg` option would still be the matching export.